The SAST Evaluation Tool, part of Anthropic's anthropics/claude-code-security-review repository, lets a user run the Claude Code Security Reviewer on any GitHub pull request (PR) and analyze the security findings that result. The Claude Code Security Reviewer is the repository's AI-powered security review tool, and SAST means Static Application Security Testing. Three uses are documented for the evaluation tool: testing the reviewer on specific PRs, evaluating its performance and accuracy, and debugging security analysis issues.